**`store.readiness_grace_seconds`**

`store.readiness_grace_seconds` is a Claude apps gateway setting that keeps gateway replicas passing their readiness check through a short Postgres outage. It complements the gateway's default fail-open spend check, which lets requests proceed when Postgres is unreachable or times out. Failing open is useful only while the load balancer or orchestrator continues to route traffic to the gateway, and this setting addresses that condition for brief outages.